An application built on `claude-mythos-preview`, `claude-mythos-5`, `claude-mythos-5-1` or `claude-mythos-5-2` can send a JSON schema with its request and receive a response that follows it. So can one built on the Fable models `claude-fable-5`, `claude-fable-5-1` or `claude-fable-5-2`. On Claude Platform, all seven are supported models for the feature known as structured outputs.